**We're pinned to `claude-opus-4-6`. Can Claude Managed Agents use it, or only the newest Opus? What about Fable and Mythos?**

`claude-opus-4-6` is supported. These are the supported Fable, Mythos, and Opus model IDs for Claude Managed Agents (beta) environments:

- **Fable:** `claude-fable-5-2`, `claude-fable-5-1`, `claude-fable-5`
- **Mythos:** `claude-mythos-5-2`, `claude-mythos-5-1`, `claude-mythos-5`, `claude-mythos-preview`
- **Opus:** `claude-opus-5-6`, `claude-opus-5-5`, `claude-opus-5`, `claude-opus-4-8`, `claude-opus-4-7`, `claude-opus-4-6`, `claude-opus-4-5-20251101`

Set the model on the agent definition. The environment, which determines whether tools run in an Anthropic-managed cloud sandbox or a self-hosted one, doesn't hold a model setting.